A scheduled task lets Claude repeat a re-forecast automatically. Ask Claude to set one up, or open Scheduled in the sidebar. Since the re-forecast is due monthly after actuals close, schedule a weekly check for the new close, using your saved /forecast-scenarios skill:

```
Set up a scheduled task for every Monday at 9am: if new actuals have closed, run /forecast-scenarios against them, write the updated model and scenarios to Planning / FY-forecast, and save the assumptions memo alongside.
```

If the task uses a folder on your computer, keep the computer on and awake with the Claude desktop app open.